Fatima oversees four teams: one building something brand new, one maintaining a ten-year-old product, one recovering from an outage and one whose user numbers are climbing fast. She doubts that all four should divide their time identically.

The roadmap-update skill in Anthropic's Product Management plugin starts from a split that is healthy for most product teams, 70% planned features, 20% technical health and 10% unplanned work, and says to adjust those ratios to team context. It names four contexts. A new product gets more feature work and less tech debt work. A mature product gets more tech debt and reliability investment. A post-incident team puts more into reliability and less into features. A product in rapid growth needs more scalability and performance work.

Each of Fatima's teams matches one case, so she shifts the 70/20/10 baseline in a different direction for each.